The team behind a recipe website ships to staging with an in-house script. They want an assistant that can decide to run it when someone says "deploy main", while the script itself stays in their own code.

In Claude Managed Agents (beta), that is an agent with a custom tool: the agent calls the tool, and the team's client runs it and returns the result. The Python SDK creates the agent with `client.beta.agents.create`, here using `claude-opus-5-6`:

```python
from anthropic import Anthropic

client = Anthropic()

agent = client.beta.agents.create(
    name="Release Agent",
    model="claude-opus-5-6",
    tools=[
        {
            "type": "custom",
            "name": "deploy",
            "description": "Deploy a Git branch to staging",
            "input_schema": {
                "type": "object",
                "properties": {
                    "branch": {"type": "string", "description": "Branch name"},
                },
                "required": ["branch"],
            },
        },
    ],
)
print(agent.id)
```

The `input_schema` makes `branch` a required string. The team keeps `agent.id`, because a session is then created for that agent.